**Batch bundle in FHIR: one bad entry sinks the whole request?**

No, that describes a transaction bundle. In a FHIR batch Bundle, each entry is processed independently, and partial success is allowed, so some entries can succeed while another fails. The bundle reference of the `fhir-developer` skill in Anthropic's Claude for Healthcare plugin gives independent operations as the use case for batches. Its example batch reads two patients with GET and creates an Observation with POST in the same request. Because entries stand alone, the response reports a status for each entry instead of one verdict for the bundle. A request becomes a batch when the Bundle has `"type": "batch"`.